# How to move Claude Enterprise members to custom roles with the bulk assignment tool

This procedure is for Claude Enterprise organizations that haven't enabled group mappings, the setting that assigns roles from identity provider groups. Changing member roles through a custom role requires User Management set to Manage.

**1. Finish the setup first.** Don't migrate anyone until all of these are done:

- Custom roles are created.
- Admin and connector permissions are configured, if you use them.
- Groups are created.
- All members are verified as assigned to groups.

A member who is moved earlier than that immediately loses all governed features along with the role they had before.

**2. Look for members without a group.** Open Organization settings > Members and apply the Role and Group filters to find people who aren't in any group. As an alternative, click "Export CSV" to download the full member list, which includes role and group columns. Add the unassigned members to the right groups before you continue.

**3. Change the role.** Still in Organization settings > Members:

1. Select the members to migrate, using the Role and Group filters.
2. Click "Update # selected."
3. Under Action, select "Change role."
4. Under Role, select "Custom."
5. Click "Update members."

**4. Work in stages.** Anthropic recommends that the first batch be a pilot group of one team or department. Check that the pilot members have the feature access their group and role assignments should give them. If something is off, switch the affected members back to their previous role while you adjust the setup. Repeat step 3 for more members once the pilot confirms that it works.